A build broke on an animator's workstation some time during an afternoon of Claude Code use, and the studio's tools developer hopes to replay everything the machine did in those hours from the stored conversation.

The Compliance API local session transcript, returned to Claude Enterprise organizations by `GET /v1/compliance/apps/sessions/local/{session_id}/messages`, covers part of that story. It shows what Claude was asked to do and what it returned. It is not a record of what occurred on the device.

File and network activity is visible only through the tool calls and tool results in the transcript. A file read that appears as a tool call can be inspected there. Anything that never reached the Claude API, such as a local file the session never sent, is not captured. For such activity, the developer must rely on records from the workstation itself.